# Worked Example: The Final Re-Read in the litigation-legal Cold-Start Interview

Suppose a lawyer with the `firm-associate` role has just finished the `/cold-start-interview` skill in Anthropic's litigation-legal plugin. Before the plugin config (the practice profile) is committed, the skill tells Claude to re-read every captured answer in order.

**What Part B should have produced.** That part of the interview asks for the theory of the case as a story, not the complaint: two sentences telling a jury why the client wins. The notes should hold a paragraph on our theory, a paragraph on the other side's, the key facts for and against, the legal issue that matters most, and the pivot fact, meaning the fact the case turns on.

**Check one, contradictions.** The skill's own illustration is a user who said "fight everything" in risk appetite and "settle quickly" in demand-letter default. The instruction is to surface both answers and ask which governs.

**Check two, drifted specifics.** If a name, date or threshold changed between parts of the interview, Claude is to confirm the final value with the user.

**Check three, skipped gaps.** Blank sections are worth naming when the user might prefer to complete them now and not later through `--redo`, the flag that re-runs the full interview.

**The role-specific check.** Imagine that this associate described both theories but never stated a pivot fact. For the `firm-associate` role, the skill requires a double-check that the pivot fact and the seed brief (the prior brief in house style) were both captured, and it calls these two items "load-bearing." Claude is therefore directed to name the missing pivot fact explicitly before writing the profile. A missing seed brief would be handled the same way.